**Q: How did Medkit's creator organize his Claude Code work? One long session or several?**

Several. Bedirhan Keskin built Medkit, the simulated-patient training tool that won first place in the Built with Opus 4.7 hackathon, across four separate Claude Code sessions. One covered the voice engine, one content generation, one the 3D game layer and one the core app. He kept each session's context clean and made progress on all four at once. His way of giving instructions was a "talk, don't type" approach: he worked almost entirely by voice.